A journalist writing about AI vendors and their customers is looking for a customer who has spoken candidly about providers keeping request data. JetBrains CTO Vladislav Tankov did so in Anthropic's August 2026 interview about Claude Fable 5. "It's no secret: we'd prefer zero data retention," he said. He added that he saw no other way for Anthropic to understand what was asked and where a classifier, its safeguard for flagging requests, may have worked incorrectly. His acceptance came with a condition: reviews should be only to investigate the most serious cases flagged. On those terms he called it a fair tradeoff for access to frontier intelligence that lets his team do their best work.